**`allowedTools` and hooks: what to check for file permission errors**

`allowedTools` and `hooks` both affect whether a Claude Agent SDK agent can carry out a file operation. `allowedTools` is the array of tool names that the agent can use, and hooks intercept tool calls before execution and can deny them. When an agent built with the TypeScript SDK hits permission errors on file operations, the fix is to check the hooks configuration and confirm that the necessary tools appear in `allowedTools`.